**Q: If I hook Claude up to our CRM, doesn't it get some kind of admin view of every account in the company?**

It gets the view that you have. In each tool you connect, whether calendar, email or CRM, Claude works through your own account, so it has the same access you do. The records you can open in the CRM are the ones Claude can search. That matching access covers actions as well, since a connector (the link between Claude and a tool) lets Claude both search an app and act in it. Whether Claude asks you before an action such as changing a record depends on your permission setting.